**Turning off email invitations for Claude artifacts**

Email invitations for Claude artifacts (beta) are controlled by an owner on Team and Enterprise plans. If an owner turns them off, invited people can't open the artifact until the setting is turned back on. Accepted invitations aren't deleted, and pending ones still expire 30 days after they were sent. One group keeps access: colleagues invited at a domain your company has verified, while they're signed in to another organization under your parent organization and the Enterprise setting "Email invitations within your parent organization" is on.